The escalation triggers in the dsar-response skill of Anthropic's claude-for-legal privacy-legal plugin tell Claude when to escalate a Data Subject Access Request (DSAR), per the escalation table in the plugin's CLAUDE.md configuration file. There are five: the requester is or might be a plaintiff, opposing counsel or journalist; the scope is unusual ("all data including internal communications about me"); a litigation hold covers the individual's data; the requester is disputing a previous DSAR response; or any regulator is cc'd or mentioned.